Reviewing the intake form for a turned shaft, an estimator notices a tight tolerance with nothing showing where it came from. Nobody can point to the drawing note or message behind it, but it looks reasonable, and she considers pricing to it anyway.

The quote-build skill in Anthropic's Claude for Manufacturing plugin lists this among its failure modes. When a spec on the intake form, the record of the request that the quote is built from, has no source reference, the skill tells Claude to block that spec. Its reasoning is that "An unsourced tolerance is an inference, and inferences get priced and then committed to contractually." A tolerance that merely seems plausible would otherwise shape the price and become a commitment to the customer, so Claude blocks it instead of pricing it.